Older prompts and responses carry no promise of an audit record if Anthropic staff view them. Some content still held in the retention window could produce an event anyway, yet that outcome is possible rather than assured. The dividing line is the date when Access Transparency, Claude Platform's record of human access by Anthropic personnel, was enabled for the organization or workspace. Even after that switch, allow as long as 2 hours before content counts as covered.